The import wizard in Claude Desktop on third-party (3P) handles a folder that is added a second time by skipping the sessions it marks as already imported and copying the rest. There are two exceptions to expect. A session that changed after its import is copied again as a separate session, and a project can arrive a second time with a number after its name, such as **Northwind (1)**. On Claude Desktop versions before 3.1623.0, the wizard copies every session again.